`extraBodyParams` and `extraQueryParams`, the Anthropic PHP SDK's options for extra request parameters, follow different rules when a key overlaps a documented parameter. A matching key in `extraBodyParams` wins outright: its value replaces the entire parameter, nested values included. Query parameters should not overlap at all, so give each one a single home, either the documented parameter or `extraQueryParams`. Below, the extra `max_tokens` value of 2048 replaces 1024.

```php
use Anthropic\RequestOptions;

$message = $client->messages->create(
    maxTokens: 1024,
    messages: [['role' => 'user', 'content' => 'Hello, Claude']],
    model: 'claude-opus-5-6',
    requestOptions: RequestOptions::with(
        extraBodyParams: ['max_tokens' => 2048],
    ),
);
```